A message such as "askdj aksjdh asjkdbhas kjdhas 1+1 ajsdh" still drew a tool call from Claude Haiku 5.5 (`claude-haiku-5-5`): it used `send_text_to_user` to say that it was not sure it understood and to ask what the user needed help with. A plain greeting was answered through the same text-sending tool. The setting behind this behavior is the Claude API's `tool_choice={"type": "any"}`, which requires one of the provided tools, as shown by the Python SMS chatbot in the Claude Cookbook notebook "Tool choice", published May 15, 2024. On Claude Opus 5.5, Claude Sonnet 5.5, and Claude Fable 5.1, that setting returns a 400.